An HR partner is onboarding three people to a team that holds Red Team Access in Anthropic's Cyber Verification Program: a contractor, an employee in a country whose law restricts criminal-record searches, and a former analyst who holds a government clearance. He is unsure what screening each one needs.

The Background Checks requirement is identical for Red Team Access and Specialized Access. Every Approved User, meaning each person approved under the grant, must have passed an identity check and, where lawful, a criminal-history check. Contractors are included, so the first person needs both. For the second, where local law restricts criminal checks, identity, right-to-work, or employment verification is accepted. The third needs nothing further, because government vetting or a clearance satisfies the requirement.